**The last-message member of the thread helper in four SDKs**

`lastMessage` and its variants return the finished response of a streamed turn in the C#, Go, Java and PHP SDKs for Claude, when you use the helper for message threads (beta). The member sits on the thread, not on the stream. A turn that ends in a refusal doesn't update it: you get the response of the turn before, or nothing if the refused turn was the first. The stream's events are where the refusal can be read.

```text
C#:    thread.LastMessage
Go:    thread.LastMessage()
Java:  thread.lastMessage()
PHP:   $thread->lastMessage()
```